`~/.mcp-inspector/mcp.json` is the default catalog for `mcpdo`, the experimental connect-once Model Context Protocol (MCP) client. The catalog holds the named server entries that `mcpdo connect` can open, and it behaves exactly as it does for the other MCP Inspector clients. The `--catalog` flag or the `MCP_CATALOG_PATH` variable overrides the location. `mcpdo` has no commands for editing the catalog, so changes are made directly in the file.